An agent works through part of a long, multistep job and then replies with a list of remaining items, an offer to keep going, or a stop at a routine obstacle. This is a known behavior of Claude Fable 5.2: a turn can close while the task is still incomplete. It happens sometimes, not on every run. Of the five effort levels that set thinking depth (`low`, `medium`, `high`, `xhigh`, and `max`), it appears more often at `low` and `medium`.